# Exercises: write the JSON keys that these Java classes produce with Claude structured outputs

Each exercise shows classes from which the Claude Java SDK derives a structured outputs JSON schema. Work out the keys before reading the solution.

## Exercise 1

```java
static class Setting {
    private String myValue;
    private String scratch;

    public String getMyValue() { return myValue; }
}
```

**Solution:** the only property is `"myValue"`. By default, `public` fields and `public` getters become properties while non-`public` members stay out, so `scratch` is absent. The name comes from the getter `getMyValue()`. Jackson annotations can change the selection, and a getter with an unconventional name has to be annotated with `@JsonProperty`.

## Exercise 2

```java
static class A { public String a; }
static class B { public String b; }

static class Composed {
    public A composedA;
    public B composedB;
}
```

**Solution:** this is composition, meaning that one class holds others as fields. The top-level keys are the field names, and each key holds its own object:

```json
{
  "composedA": { "a": "hello" },
  "composedB": { "b": "world" }
}
```

## Exercise 3

```java
static class Base { public String a; }

static class Derived extends Base {
    public String b;
}
```

**Solution:** this is inheritance. With the schema derived from `Derived`, the inherited `a` appears next to `b` in a single object, and no key represents `Base`:

```json
{
  "a": "hello",
  "b": "world"
}
```

Exercises 2 and 3 carry the same two strings, yet the composed classes give nested output and the subclass gives flat output.